A software analyst writing about collaboration tools wants to know how long it took one large vendor to get a newly released model into customers' hands.

Zoom offers a documented case. Anthropic's case study on Zoom reports that the company deployed Claude 3.5 Sonnet within two weeks of the model's release. It also lists rapid integration as a general outcome, with Zoom's AI features being enhanced within just two weeks of new model releases. According to the case study, the quick adoption of Claude 3.5 Sonnet kept a secure foundation for Zoom AI Companion, the company's AI assistant, and placed Zoom's customers among the first to benefit from the model's capabilities. Zoom uses Claude together with other third-party models in what it calls its federated approach.